# How to Upload a New Plugin Version with cURL

These steps publish new files to an organization-owned Plugin through Create Plugin Version in Claude's Plugins API, which is for Claude Enterprise organizations.

1. **Get a credential.** Use an Admin API key that has the `write:plugins` scope.
2. **Check the manifest.** The upload has to contain `.claude-plugin/plugin.json`, and the `name` in that manifest has to equal the `name` of the Plugin being updated. An uploaded manifest's `description` is limited to 500 characters, and one that the manifest takes from a `SKILL.md` is cut to its first 500.
3. **Attach the files.** The body is `multipart/form-data`, the same upload used to create a Plugin. Name every file part `files[]`, since a part called plain `files` is not read. Set each part's filename to the file's path inside the Plugin. A single `.zip` or `.plugin` archive holding all the files works as well.
4. **Add release notes if wanted.** The optional `release_notes` field takes up to 5,000 characters and appears in the version history in claude.ai.

```bash
curl https://api.anthropic.com/v1/organizations/plugins/$PLUGIN_ID/versions \
    -H 'Content-Type: multipart/form-data' \
    -H 'anthropic-version: 2026-10-21' \
    -H "Authorization: Bearer $ANTHROPIC_API_KEY" \
    -F 'files[]=@plugin.json;filename=.claude-plugin/plugin.json' \
    -F 'files[]=@SKILL.md;filename=skills/review-pr/SKILL.md' \
    -F 'release_notes=Adds a review checklist for database migrations.'
```

The `description` in the response may be longer than the manifest's. When the manifest's description matches the first 500 characters of exactly one distinct skill `description` in the version's `components`, the API returns that skill description in its place.